**AWS Marketplace MCP: what it helps with**

AWS Marketplace MCP is the name used in the Claude marketplace listing for the AWS Marketplace plugin. The listing says it helps with three tasks. It helps users find a technology solution among over 30K software, data and services offerings on AWS Marketplace, it helps them compare alternatives, and it helps them request private offers from sellers.